An operations analyst at a furniture wholesaler is importing last quarter's sales notes from a spreadsheet into HubSpot. His script sends only the text of each note, and he wonders whether any other field must be present before he runs it.

One more field is mandatory. The HubSpot reference in the hubspot plugin of anthropics/claude-tag-plugins states that `hs_timestamp` is required when creating any engagement record, meaning a call, email, meeting, note or task. Its value is given either as an ISO-8601 string or as epoch milliseconds. His request to `POST /crm/v3/objects/notes` therefore needs a body like this:

```json
{
  "properties": {
    "hs_note_body": "Asked for a quote on 40 chairs.",
    "hs_timestamp": "2025-03-04T15:30:00Z"
  }
}
```

If he later imports calls, emails, meetings or tasks, each of those create requests needs `hs_timestamp` as well.